Tomás, a freelance web developer, was interrupted halfway through installing a finance chat demo. He cannot remember whether he already created the cloud resources, and he wonders whether running the command a second time would do harm.

In the copilot-kit-ag-ui quickstart (anthropics/claude-quickstarts), provisioning is one command of the `ant` CLI:

```sh
ant apply --yes agents environments
```

It creates the cloud environment, the container in which the agent works, from the `environments/` directory, and the Claude Managed Agent from the `agents/` directory. It then writes both IDs to `claude-lock.json`. Re-running it changes nothing until a file changes, so Tomás can simply run it again. The `--yes` flag skips the confirmation prompt.